Swapping credentials on hand-built `ClientOptions` takes two steps in the C# SDK v13 for the Claude API: null out the current one, then set the new one. Order matters because v13, which uses API version `2026-10-21`, allows a single non-null value among `ApiKey`, `AuthToken` and `ClientOptions.Credentials`. An initializer such as `new() { ApiKey = apiKey, AuthToken = token }` breaks that limit, and the result is an `ArgumentException`. This form is valid:

```csharp
AnthropicClient client = new() { AuthToken = token };
```